**What does Claude actually see when one of my tool functions raises? The whole stack trace?**

Claude gets the message, not the trace. The SDK tool runner (beta) catches an exception thrown by a tool and, by default, sends it to Claude as a tool result with `is_error: true`. That result carries the exception's message. In the Python SDK it carries the exception's type as well as the message. The full stack trace isn't included.

Because the failure arrives as a tool result, Claude can respond to it. Since the exception's message is what Claude reads, a specific one such as "Weather service unavailable" gives it something to work with. To stop early instead, Python and TypeScript let you inspect tool results before the runner sends them.